A logistics startup uses Claude Fable 5.1 to sort carrier emails and draft replies. Answers are good, but responses take longer and cost more than such routine work seems to justify. The developer wants one dial that balances smartness against speed and price.

That dial is effort. On Claude Fable 5.1, effort is the primary control for trading off intelligence, latency and cost. It has five levels: `low`, `medium`, `high`, `xhigh` and `max`. The default is `high`.

The method is empirical. The developer starts at `high`, then runs the other four levels against the startup's own evals, meaning its test set of real carrier emails and expected outcomes. Comparing quality, response time and cost at each level shows which setting suits this workload. If a lower level keeps quality steady on those emails, the product can step down to it.